Prompt caching, which lets developers cache frequently used context between calls to Claude, has agentic search and tool use among the use cases Anthropic lists for it. These scenarios involve multiple rounds of tool calls and iterative changes, and each step typically requires a new API call. Anthropic says the feature can enhance performance in such work.